An operations director is weighing an AI rollout across several departments. He needs to know which teams it would serve and whether it can bend to his company's own way of working. The Claude for Manufacturing plugin has 17 skills, which are processes Claude can run. They cover six areas: sales, quality, operations, supply chain, design and setup. Some skills handle one task. Others run several in order, so Claude can carry a job through multiple steps until a person needs to review it. On the question of fit, Anthropic describes the skills as a starting point that organizations can build on to suit their specific operations. At the launch on November 12, 2026, Anthropic also said it planned to add new manufacturing skills over time.